**Q: So I can picture this page layout perfectly in my head, but every time I try to write it out for Claude Design it turns into mush. What do I do?**

Draw it on paper and upload a photo of the drawing. That is the advice of Nate Parrott, the Anthropic product designer who built Claude Design, for anyone who has a layout in mind and no words for it. He lists it among his best practices in an article dated July 24, 2026, under the heading "Sketch what you can't describe." The photo takes the place of a written description of the arrangement, so you can show Claude the layout you mean.